A researcher with raw data and an open question can work through the analysis together with Claude: the researcher steers, while Claude handles data cleaning, writes code and runs it, and produces figures for the manuscript. This way of working comes from Claude Science, a set of scientific research tools for Claude that is in beta on the Pro, Max, Ultra, Team and Enterprise plans. It must be turned on first. From then on it works in chat across web, desktop and mobile, except for organizations that have zero data retention for Claude Code, which can't use it in chat.